Contracts with service providers have to confine their use of personal information to the specified business purpose, and consumers must receive a privacy notice no later than the point of collection, setting out which categories of personal information are gathered and why. `compliance-check`, a skill in the legal plugin of the anthropics/knowledge-work-plugins repository, lists both as key obligations of the California Consumer Privacy Act / California Privacy Rights Act (CCPA / CPRA).